Sonnet and Haiku support for the computer use tool on Claude Platform covers six models. Four are Sonnet: `claude-sonnet-5-6`, `claude-sonnet-5-5`, `claude-sonnet-5` and `claude-sonnet-4-6`. Two are Haiku: `claude-haiku-5-5` and `claude-haiku-4-5-20251001`. Each supports computer use in some tool version. For instance, Claude Sonnet 4.6 works only with `computer_20251124`, which requires a beta header.